`OTEL_RESOURCE_ATTRIBUTES` is the environment variable that adds custom attributes to Claude Code's OpenTelemetry data, which lets you tell teams or departments apart. Its value is a list of comma-separated key=value pairs. By default, Claude Code sends these attributes in the OTLP resource block and on metric datapoints and events. This example labels a department, a team and a cost center:

```bash
export OTEL_RESOURCE_ATTRIBUTES="department=engineering,team.id=platform,cost_center=eng-123"
```